**`claude-lock.json` as the road trip planner's ID store**

`claude-lock.json` is where Anthropic's road trip planner app finds its planner, environment and vault IDs, read through `src/lib/resources.ts`. `ant apply` writes the file beside `package.json` when setup runs it from the project directory. `CLAUDE_AGENT_ID` and similar variables in `.env`, `.env.local` or your shell count only where the lockfile has no entry, so IDs left over from an older copy of the app cannot point it at archived resources. The setup walkthrough still advises deleting them to avoid confusion.